**Q: Opus support for programmatic tool calling goes back to 4.5, so the Sonnet list starts at the same version, right?**

It doesn't. Claude Sonnet 4.6 is the only 4.x Sonnet listed for programmatic tool calling, the Messages API feature in which Claude writes code that calls your tools in a code execution container. The four supported Sonnet models are Claude Sonnet 5.6, Sonnet 5.5, Sonnet 5, and Sonnet 4.6. Each is listed on all four platforms: the Claude API, Claude Platform on AWS, Claude Models on Google Cloud (Anthropic managed), and Microsoft Foundry (hosted on Anthropic). The code execution tool must be version `code_execution_20260120` or later.